**Design note: grouping Claude Code permission outcomes by `source`**

Our dashboard reads the `claude_code.tool_decision` event from Claude Code's OpenTelemetry export and groups it by `source`, the attribute that says where a permission decision came from.

*Automatic decisions.* `"config"` covers calls decided without a prompt. Causes include project settings, personal allow or deny rules, enterprise managed policy, the `--allowedTools` or `--disallowedTools` flags, the active permission mode, the auto mode classifier, an inherently safe tool, and a session grant given earlier in the same interactive CLI session. From v2.1.336, an Agent SDK `canUseTool` callback or `--permission-prompt-tool` tool that answers with `decisionClassification: "config"` lands here too. We won't break this panel down by rule, because the value doesn't reveal which cause matched and no attribute names the refusing rule or setting.

*Hooks.* `"hook"` means a `PreToolUse` or `PermissionRequest` hook returned the decision.

*User accepts.* `"user_permanent"` follows a "Yes, and don't ask again" choice, which saves an allow rule to personal settings. `"user_temporary"` follows a one-time "Yes", or a rest-of-session grant on a file edit or read prompt.

*User rejects.* `"user_reject"` records "No", or `Esc` at a Bash, PowerShell or file permission prompt in the interactive CLI. `"user_abort"` records a prompt dismissed unanswered, such as `Esc` at an MCP tool or WebFetch prompt, or a turn interrupted during a pending permission request in Agent SDK and `-p` sessions.

*Separate panel.* Agent SDK and non-interactive `-p` sessions get their own view, since a match on a saved rule or grant there can produce `"user_permanent"` (personal allow rule), `"user_temporary"` (session grant) or `"user_reject"` (personal deny rule) instead of `"config"`.